The **Claude's connectors** tab in Claude Tag treats the first credential for a service in a special way: it applies in all of Slack the moment it is saved. That means the channels of every paired workspace inherit it right away. An admin who wants a credential limited to one channel should add it by another route from the start, such as from that channel's page or inside a bundle whose **Where it applies** list holds only that channel.